**Practice problems: sandbox containers on a self-hosted Claude Managed Agents server**

Each problem concerns a production worker, meaning `ant beta:worker run` executing one session's tools in its own container built from a custom image.

**Problem 1.** A developer copies `export ANTHROPIC_BASE_URL=http://127.0.0.1:8400` from a quickstart terminal into the container's settings. Is that valid?

*Answer:* No. The container can't reach the server at that address. The variable needs an address of the server that is reachable from inside the container.

**Problem 2.** An image has `curl`, `jq`, and Git 2.34. What must change?

*Answer:* Two things. Git has to be version 2.38 or later, and ripgrep has to be added, because the worker's `grep` tool performs its searches with it.

**Problem 3.** The corrected image will now run on Kubernetes. Is the package list complete?

*Answer:* Not yet. The sandbox's startup checks there use `nc`, so install one that handles IPv6 and accepts both `-z` and `-w`.

**Problem 4.** Image A starts the worker directly. Image B runs `kubernetes/sandbox/worker.sh` from the release archive. What does each one do about the wrapper scripts `cma-with-egress`, which points tools at the egress gateway if the server runs one, and `cma-with-repositories`, which clones the session's repositories?

*Answer:* Both images install the two scripts in `/usr/local/bin` and make them executable. Image A also places them ahead of its command:

```bash
cma-with-egress cma-with-repositories ant beta:worker run ...
```

Image B leaves the prefix off, because `worker.sh` starts the worker in that form.